"Tied" needs a qualifier when it describes two Claude prompt variants, because the word is metric-relative. One measured ablation, which tested a cleaned opener against the same opener plus a forced-reasoning ritual, produced an exact tie on the held quality gate. The partial-credit diagnostic in that same comparison still moved. A report of a tie should therefore state which metric tied, since equality on one measure does not establish equality on the others.